Business analysts needed to pull performance data without stepping out of their workflow, so their employer wrote a Claude Code skill linking Claude to the company's internal analytics platform. It then shipped that skill as a plugin before rolling out broadly to the business. Anthropic offered this example of plugin distribution in its May 2026 article on large codebases, identifying the company only as "a large retail organization we work with."